**Making a slash command user-only**

For a sensitive operation, the plugin-dev plugin's frontmatter reference considers it safer when a Claude Code slash command runs only because a person typed it as `/command`. Reaching that state means taking the command away from the SlashCommand tool, through which Claude would otherwise be able to invoke it programmatically. The switch that does so lives in the command file's YAML frontmatter and is written as follows:

```yaml
disable-model-invocation: true
```